Nadia is tuning the speed of the service that approves or rejects her company's Claude traffic. She needs to know how long Claude's inference waits for her service's answer, and her notes list a single figure that nobody can confirm.

There are two figures for inference, and the Compliance API's feed (`GET /v1/compliance/activities`) records both. Her service is the endpoint for Inference hooks, and each `inference_hooks_config_updated` activity, written when that configuration is created or updated, includes them. `prompt_verdict_timeout_ms` is how long inference waits for the verdict on the prompt. `final_verdict_timeout_ms` is how long inference waits for the verdict on the response.

Both numbers are in milliseconds, so Nadia should convert them before comparing with a dashboard that reports seconds, and she should measure her prompt checks and response checks separately.